# When server count follows traffic, the restart differs

Order volume at a food-delivery company swings between lunch and midnight, so its menu-updating agents run on servers whose number adjusts automatically. The deployment is self-hosted Claude Managed Agents on Kubernetes. For the upgrade, the engineer scaled the server Deployment down with `--replicas=0` and expects this command to bring it back:

```bash
helm upgrade cma-server kubernetes/server/chart --namespace cma-server -f cma-server-values.yaml --wait
```

With autoscaling in use, it won't. The usual `helm upgrade` of the server chart doesn't start servers that were stopped for the upgrade. Anthropic provides a separate two-step procedure for autoscaled servers, and those steps are what start them.

The engineer notes this in the runbook before the maintenance window opens: at the point where the server chart is upgraded, follow the autoscaled-servers steps, and move on to the sandbox chart afterward.